Claude Desktop's DevTools, opened through View → Toggle Developer Tools, are where an MCP-app widget is debugged, according to Anthropic's `build-mcp-app` skill. The widget's iframe has its own console, reached by switching the context dropdown at the top-left of the Console tab from "top" to the widget's iframe. Content Security Policy (CSP) violations, uncaught exceptions and import errors all surface there, while the host's main console stays silent.